# Questions about resuming after a `claude -p` run has ended

**I stopped a non-interactive Claude Code run with `kill`. Why is there no result?**
SIGTERM, from `kill` or a process supervisor, ends `claude -p` with exit code 143. The turn that was in progress is left unfinished, and Claude Code records no result for it.

**Can I stop a run so that the turn ends instead?**
Yes. Send SIGINT first, or call `interrupt()` in the Agent SDK, and then stop the process.

**Will resuming the session finish the interrupted turn?**
By default it won't. Claude Code keeps the interrupted turn as it is, and the conversation follows your next prompt. Set `CLAUDE_CODE_RESUME_INTERRUPTED_TURN=1` to have Claude Code continue that turn on resume.

**The run was waiting on a permission prompt. What became of the prompt?**
With SIGTERM sent to the process, the prompt stays unanswered. With a program that closes the session through the Agent SDK, the SDK first ends Claude Code's input, before sending any signal, and the end of input makes Claude Code cancel the prompt.

**The run exited while an MCP task was still going on a remote server. Is it gone?**
The job carries on at the server, because `claude -p` doesn't wait for background MCP (Model Context Protocol) work. Resume that session to follow the task again, but don't do it as a one-shot `claude -p "<prompt>"` run.

**Does the same apply to an MCP call that was moved by automatic backgrounding?**
No. When the run ends, that call's result is lost.